**I've always grabbed Claude's answer with `response.content[0].text` in Python. A reviewer flagged that line as unsafe. What's wrong with it?**

That line assumes the first item is text, and the list can hold other kinds of items. In the Anthropic Python SDK, `client.messages.create` returns a response whose `content` is a list of content block objects. `TextBlock` is one kind, and `ThinkingBlock`, `ToolUseBlock` and others can appear as well. Your code has to look at a block's `.type` before it touches `.text`:

```python
for block in response.content:
    if block.type == "text":
        print(block.text)
```

The loop visits every block in the Claude API response, prints the ones whose type is `"text"`, and skips the rest.